When looking up where a path leads yields nothing, a write by a person's mod in Claude Code is treated as matching a remembered model call, wherever such looks are held, unless listing the folder shows no link by that name. Unmatched effects cause no policy read, apart from writes where a mod is listed in managed settings, and failures refuse matched effects only. These rules govern the early-run check in the sec-default mod.